**Suggested by history, set by a person**

"this metric's alerts self-resolved under 4% in 11 of 12 cases — suggest paging at sustained >4%/10min" is the kind of suggestion Claude draws from alert history when setting up Anthropic's oncall-kit. It is only a suggestion, because rule 15 of the kit leaves the figure to a human. Each pageable metric ends up with three things: a threshold, how long it must be sustained, and exemptions for deploys or known-noisy periods. This is the paging criteria block of the Interview phase in the `oncall-setup` skill.